The `with client.beta.sessions.events.stream(session.id) as stream:` block in the Anthropic Python SDK holds two jobs for a Claude Managed Agents (beta) session, which is a running agent instance. The block first calls `client.beta.sessions.events.send(...)` to deliver the user message, at a point where the stream is already open. It then reads the events that arrive with `for event in stream:`.

```python
with client.beta.sessions.events.stream(session.id) as stream:
    client.beta.sessions.events.send(
        session.id,
        events=[
            {
                "type": "user.message",
                "content": [{"type": "text", "text": "Write a script that prints the first ten primes"}],
            },
        ],
    )

    for event in stream:
        print(event.type)
        if event.type == "session.status_idle":
            break
```